Claude Models on Google Cloud (Google managed) and Microsoft Foundry share the same availability for thinking, the Claude feature for reasoning through a problem before answering. On each, the Messages API has thinking available with all models. Neither platform lists Managed Agents for thinking. The qualifier on the Google offering matters, since Claude Models on Google Cloud (Anthropic managed) is a separate platform that lists thinking for both APIs.